**Safe to build content blocks purely from deltas?**

*My plan for Claude Messages API streaming: make an empty buffer at `content_block_start`, fill it from `content_block_delta` events, and read it at `content_block_stop`. Will that cover every block type?*

It won't. A block may have any number of deltas, including none, and three kinds are delivered whole with no `content_block_delta` events at all:

- server tool results, for example `web_search_tool_result`
- the `fallback` block that marks each model boundary in a server-side fallback
- `redacted_thinking` blocks, unless you ask for token estimates

A buffer fed only by deltas would stay empty for these. Write the handler so that a start event followed directly by a stop event counts as a normal, valid block.